`claude_artifact_invite_created` is an activity type in Anthropic's Compliance API activity feed, which is read with `GET /v1/compliance/activities`. It records that a member invited an email address from outside the organization to a Claude artifact, or invited that address again. The activity is stored in the organization of the artifact's owner, and its `actor` is the member who sent the invitation. Its fields include `claude_artifact_id`, `claude_artifact_invite_id` (the tagged ID of the invitation), `invitee_email` (the address the invitation was sent to) and `role`.